**The examples pattern for Agent Skills**

The examples pattern supplies input/output pairs inside an Agent Skill on Claude Platform, the same technique used in regular prompting. Each pair shows a sample input and the output wanted for it. The pattern fits Skills whose output quality depends on seeing examples. Compared with descriptions alone, examples communicate the desired style and level of detail to Claude more clearly.